`EnvironmentWorker` is the Anthropic SDK class that serves as the primary way to run a worker for a self-hosted Claude Managed Agents environment, where tools execute on your infrastructure. It wraps the poll -> dispatch -> tool-execute loop. Its `.run()` method is the always-on form of that loop and continues until cancelled. In Python, with `worker` an `EnvironmentWorker` instance, it starts as an asyncio task:

```python
task = asyncio.create_task(worker.run())
```